**Q: I figured `enabledMcpjsonServers` was just another spelling of `enabledMcpServers` in Claude Code. They do the same thing, don't they?**

They look alike but are unrelated. `enabledMcpjsonServers` and `disabledMcpjsonServers` control approval of Model Context Protocol (MCP) servers that are defined in a project's `.mcp.json` file.

`enabledMcpServers` and `disabledMcpServers`, without `json` in the name, are the lists in `~/.claude.json` where Claude Code records, per project, the servers you toggle in the `/mcp` panel. `disabledMcpServers` opts out of servers such as user-configured and plugin servers, while `enabledMcpServers` opts in to default-off built-in servers such as `computer-use`. To approve or reject a `.mcp.json` server, use the `json` pair.